No error appeared when a brewery chain's developer resumed a session listing from a position saved two days earlier. The final total was nonetheless lower than she expected. The walk had been parked after a 503 about retention overrides.

The Compliance API's local session list endpoint, which lists sessions that run on users' machines, still accepts a page token older than 24 hours. It re-evaluates that token against the current retention boundary, though, so a parked walk resumed with it can skip sessions while its requests succeed.

After "The local-sessions index cannot currently evaluate retention overrides for this page. Try again later.", discard the saved token and restart the listing later without the `page` parameter. The alternative is to narrow the `created_at` window until the request succeeds, then export the skipped range separately on a later run.